**Q: Submitted a BigQuery job, got an ID back, and polling it returns `404 notFound`. Did the job vanish?**

Check the location parameter before concluding that. BigQuery jobs run in the location of the data they touch, and once a job exists, every `jobs.get`, `getQueryResults` and `jobs.cancel` call for it must pass the same `?location=`. A missing or wrong location returns `404 notFound`, which the bigquery plugin's REST reference in `anthropics/claude-tag-plugins` calls misleading. That reference names the behavior location pinning. The three calls that need the parameter, with `{p}` as the project, are these:

```
GET  /projects/{p}/jobs/{jobId}           # jobs.get
GET  /projects/{p}/queries/{jobId}        # jobs.getQueryResults
POST /projects/{p}/jobs/{jobId}/cancel    # jobs.cancel
```